`search_academy` is the keyword search tool of the Claude Academy connector, the read-only MCP server for Anthropic's free learning site. It searches across courses, lessons, tutorials, and use cases, and the search can optionally be limited to one kind of content or to one product. Results come back ranked, with links, and they say which pages include video.